**The shipped file policy: path resolution and its reach**

The file policy shipped with the beta browser toolset (`BetaLocalFilePolicy` in Python, `BetaNodeFilePolicy` in TypeScript) confines what Claude can upload. For every upload path, the SDK resolves it, follows any symlinks, and refuses the path if it lands outside the upload roots, which are the directories you listed as allowed. All of this is evaluated on the filesystem of the process running the SDK. A browser sharing that filesystem is protected, while a remote browser is not.